Someone who has had early wins with Claude Code and is ready to give it whole projects fits the audience of one particular Anthropic workshop, provided they have completed Claude Code, Level 1 or already work with Claude Code hands-on. That person may be an individual contributor or a leader: the span covers engineers and data scientists up to engineering managers, directors and CTOs. The fields named are engineering, IT and infrastructure, data, AI and product. The workshop with this audience is Claude Code, Level 2.